**Four ways to anchor a project, compared**

The Parameter Fixation Strategy reference, part of the scientific-problem-selection skill in Anthropic's bio-research plugin, describes four common strategic choices. In each, the scientist fixes one project parameter (commits to keeping it) and lets two others float (leaves them open to change). "System" means the organism, tissue, cell type or molecule under study.

| Fixed | Floating | Suits a scientist who | Enables |
|---|---|---|---|
| System | Question, tool | Is an expert in the organism, tissue or cell type | Asking multiple questions, trying various tools |
| Question | System, tool | Cares deeply about a biological phenomenon | Testing across systems, using the best tool for each |
| Tool | System, question | Is developing or mastering a technology | Finding the best applications, comparing across systems |
| Application | System, tool | Has a specific translational goal | Trying multiple approaches, testing in different models |

Each choice comes with an illustrative statement in a scientist's voice.

- System: "I study *Drosophila* neural development; I'll let the specific questions and methods emerge"
- Question: "I want to understand phase separation; I'll study it wherever it's clearest"
- Tool: "I'm building a new microscopy method; I'll find the most impactful uses"
- Application: "I want to treat disease X; I'm open to any validated approach"

Two of the choices, fixing the question and fixing the application, leave the same pair floating, system and tool. They differ in what motivates the scientist: the first starts from a phenomenon to be understood, and the second from a translational goal such as treating a disease. The system floats in three of the four choices, and so does the tool.